**Q: I'd like to try out publishing to the MCP Registry, but I haven't written a server in TypeScript yet. Is there something ready-made I can use for a practice run?**

Yes. The `modelcontextprotocol/quickstart-resources` repository on GitHub contains a sample Model Context Protocol server called `weather-server-typescript`. These commands make a shallow clone, copy out just that server, delete the rest of the clone and move you into the copied directory:

```bash
git clone --depth 1 https://github.com/modelcontextprotocol/quickstart-resources.git
cp -r quickstart-resources/weather-server-typescript .
rm -rf quickstart-resources
cd weather-server-typescript
```

From there, edit `package.json` with your own information and continue with the normal publishing steps using the `mcp-publisher` CLI. The MCP Registry is in preview, so data resets may occur before general availability.